`found`, as the `type` of `purview_sensitivity_labels` in the Compliance API, comes with a `labels` array of up to 16 Microsoft Purview sensitivity labels that Anthropic located in an uploaded file. The name promises less than it suggests, since the array can be empty or incomplete. Its values are read from the file, and anyone who can edit that file can change or remove them ahead of the upload. Label reporting is in beta for Claude Enterprise organizations.

```json
{
  "type": "found",
  "labels": [
    {"label_id": "1e5447a7-0548-4856-b1af-4c253c3ad016"}
  ]
}
```